`messages`, the first argument of `MerchantAgent.stream_turn` in the `merchant_agent_runtime` package of Anthropic's `commerce-agents` repository, is the conversation so far, ending with the operator's message. The turn adds to this list in place. First comes a system message with the turn's context (store context, memory facts and clock), followed by the assistant messages and tool results. Nothing earlier in the list is edited, which lets the host store it as is. Models before 5.5 follow a different loop.

```python
async for event in agent.stream_turn(messages, session, state):
    send(to_sse(event))
```